**My Claude Tag rule has `*.example.com` as its host, yet plain example.com isn't covered. Is that a bug?**

That is the defined behavior. For a Bundle Domain, which is a network rule of a Claude Tag Bundle in the beta Claude API, an entry in `match.hosts` takes one of two forms: a hostname, or `*.` followed by a domain. The wildcard form `*.example.com` does not include `example.com` itself.

To cover the bare domain as well, send both entries to the Update Bundle Domain endpoint:

```json
{
  "match": {
    "hosts": ["example.com", "*.example.com"]
  }
}
```

Because `hosts` is sent as the whole list, add any other hosts the rule should still cover to the same array.